No single percentage gives the cost of reading cached prompt tokens across all Claude models, so an estimate has to start from the model in use. Ten percent of base input applies to Claude Haiku 4.5, turning its $1 rate into $0.10 per million tokens. The 5.6 and 5.5 versions of Claude Opus and Claude Sonnet bill 5%, while the 5.2 and 5.1 versions of Claude Fable and Claude Mythos bill 2.5%. This charge is the cache read price of prompt caching.